**Detecting a fallback from `auto` to `default`**

An application using the Claude Agent SDK may need to notice when a model switch has ended classifier review. That occurs, starting with Claude Code v2.1.299, when a session in the `auto` permission mode is changed to an unsupported model through `set_model()`, `setModel()` or `applyFlagSettings()`. The signal to watch for is a message whose `permissionMode` value reads `"default"`. It comes as a `system` message, and its subtype is `status`.